**`ToolUseContent` and `ToolResultContent` pairing**

`ToolUseContent` blocks are the model's requests to call tools in Model Context Protocol (MCP) sampling, and `ToolResultContent` blocks carry the outputs. Every assistant message with `ToolUseContent` MUST be followed, before any other message, by a user message consisting entirely of `ToolResultContent`. Each tool use's `id` must have a result whose `toolUseId` is the same value. Sampling, through which servers request LLM completions from clients, is deprecated as of protocol version 2026-07-28. New implementations SHOULD NOT adopt it, and existing ones SHOULD migrate to integrating directly with LLM provider APIs.